Taking a permission away from Claude's Microsoft 365 connector can require two separate removals. Grants held by individuals, shown on the **User consent** tab in Microsoft Entra, survive a tenant-level revoke and have to be removed using PowerShell or Microsoft Graph. The tenant's own approval is withdrawn in the Microsoft Entra admin center by a Microsoft Entra administrator: go to **Enterprise applications > M365 MCP Server for Claude > Permissions**, locate the permission under **Microsoft Graph** on the **Admin consent** tab, then choose **Revoke permission** from its menu and confirm.